A product marketer has a launch clip saved on her laptop and a graphic hosted at a web address. She wants posts lined up on several networks and would like to prepare them while talking with Claude.

The Ordinal connector for Claude, which works inside a user's workspace on the Ordinal social media platform, can draft and schedule posts. It covers LinkedIn posts as well as X, Instagram, TikTok and YouTube Shorts posts. Images and video can be uploaded either from a URL or from the user's computer, so both her clip and her graphic have a route in.

Among the connector's listed tools are these three:

```
ordinal_create_post
ordinal_create_upload
ordinal_get_upload
```